`messages` is the array that carries the conversation in a Claude Messages API request, and it's where progress updates go back to Claude. Progress updates are short notes that Claude writes between tool calls, each in its own thinking block. Their display setting is in beta. In a tool loop, append Claude's entire response to `messages` before the next request, with these blocks included, just as you would for any thinking block.

```python
# Python SDK; response came from client.beta.messages.create(...)
messages.append({"role": "assistant", "content": response.content})
```